A prompt longer than 200K tokens, or a reply longer than 64K tokens, exceeds what two older Claude models allow, even though newer models handle 1M tokens of context and 128K of output. One of the pair is billed at $1 input and $5 output per MTok (million tokens), and that is Claude Haiku 4.5. The other, at $5 input and $25 output per MTok, is Claude Opus 4.5.